**What the Agent Platform partner page for Claude lists**

Google Cloud maintains a documentation page titled "Anthropic Claude models on Agent Platform" at https://docs.cloud.google.com/gemini-enterprise-agent-platform/models/partner-models/claude. It lists the Claude models that each region offers, along with their retirement dates. The page applies to Claude Models on Google Cloud (Google managed), the offering that Google operates as part of Google Cloud's Agent Platform. It also gives the steps for setting up a Google Cloud project that can use Agent Platform, which is a prerequisite for calling Claude through this offering.